**A research agent with localized search and capped fetches**

Suppose a `claude-opus-5-6` agent in Claude Managed Agents should get US-localized results from `docs.example.com` and `arxiv.org` only, avoid fetching from `ads.example.com`, and include at most 50,000 tokens of fetched content. Localization is the job of `user_location` on the search entry, and the cap is `max_content_tokens` on the fetch entry. In Python, both entries are passed to `client.beta.agents.create`. The product's beta header is `managed-agents-2026-04-01`.

```python
search = {
    "name": "web_search",
    "allowed_domains": ["docs.example.com", "arxiv.org"],
    "user_location": {
        "type": "approximate",
        "country": "US",
        "timezone": "America/Los_Angeles",
    },
}
fetch = {
    "name": "web_fetch",
    "blocked_domains": ["ads.example.com"],
    "max_content_tokens": 50_000,
}

client = Anthropic()
agent = client.beta.agents.create(
    name="Research Agent",
    model="claude-opus-5-6",
    tools=[{"type": "agent_toolset_20260401", "configs": [search, fetch]}],
)
```